**Q: I keep seeing "Email List Growth - Automations.app" mentioned. What is it, and how do I get it?**

Email List Growth - Automations.app is a plugin listed in the Claude marketplace on claude.com. It bundles 16 skills aimed at growing an email list, each handling one task in that work. Examples include `email-list-growth-audit`, which audits a website or signup funnel, and `email-signup-landing-pages`, which drafts a signup page. To install the plugin, open its marketplace listing and use the "Add to Claude" button, which opens in a new tab.